The payroll-prep skill in Anthropic's small-business plugin limits what Claude may write through the `record_time` tool. A punch, meaning a clock-in or clock-out time, can be written only if the business owner stated it. Two conditions both apply: `record_time` carries only times the owner gave, and the write happens only after the owner has seen the entry. Claude does not supply a time of its own to fill a gap in someone's shift.